A doubled plugin prefix in a skill's command was the behavior of Claude Code from v2.1.216 through v2.1.245. It occurred when the skill's author had written the plugin's prefix into the name, and Claude Code then added the prefix again. From v2.1.246 on, Claude Code leaves an existing prefix alone, and the skill is invoked as `/my-plugin:fancy`. The value involved is the frontmatter `name` in the plugin skill's `SKILL.md`, written as `name: my-plugin:fancy`.